**If the agent passes something vague to my skill's script, should the script make a best guess to keep things moving?**

No. A script in an Agent Skill should reject ambiguous input with a clear error rather than guess what was meant. The agent reads that error, and its wording directly shapes the next attempt.

Where possible, use enums and closed sets, that is, a fixed list of allowed values for an input. A `--format` flag that accepts only `json`, `csv` or `table` is one example. When the agent passes anything else, the script refuses it and lists the valid choices:

```
Error: --format must be one of: json, csv, table.
       Received: "xml"
```